The checklist item "Google retention and sharing off" was ticked after a single curl call. A reviewer at the company, which sells a trivia-writing tool to pub-quiz hosts, notices that the linked project used two Claude models on two endpoints. The company is preparing Enterprise Frontier Safeguards (EFS) on Google Cloud, a beta (Preview) feature that requires both Google settings to be off for Claude models in every linked project; otherwise Anthropic can retain requests outside the company's bucket.

The tick came too early. A `setPublisherModelConfig` request affects only the one model in its URL:

```
https://HOST/v1beta1/projects/PROJECT_ID/locations/LOCATION/publishers/anthropic/models/MODEL:setPublisherModelConfig
```

It has to be sent for each project, model and endpoint where data retention or data sharing is on, with that endpoint's own values, for instance `aiplatform.us.rep.googleapis.com` as `HOST` and `us` as `LOCATION`. New projects start with both settings off. Cyber Verification Program users consult their account team before changing either one.